**Message threads (beta)**

Message threads, a beta feature on Claude Platform, stop the conversation from being resent on each turn for as long as a thread lasts. The benefit is a lower time to first token. Cost does not fall, because the model still reads the whole conversation. Threads are therefore no substitute for prompt caching: keep the `cache_control` caching setting on every request.